**I reuse one Claude Code hook script for Stop and StopFailure, and it reads out `last_assistant_message`. On failures it says "API Error: Rate limit reached" instead of what Claude wrote. Did I wire it up wrong?**

Your wiring is fine; the field means something different on that event. With `Stop` and `SubagentStop`, `last_assistant_message` holds Claude's conversational output. With `StopFailure`, which Claude Code runs instead of `Stop` when an API error ends the turn, the field contains the rendered error text that appears in the conversation, for example `"API Error: Rate limit reached"`. It is also optional on `StopFailure`.

A shared script can check `hook_event_name` and treat the string as an error message when the value is `StopFailure`.